An engineer at a parking-permit service is typing up the request builder for Claude account login and wants to mark each field as mandatory, optional, or conditional. Most fields match the general OAuth authorization parameters, but signing in with Claude, a Beta Service whose parameters can change, treats three in its own way.

| Parameter | When | What to send |
| --- | --- | --- |
| `scope` | Required | One or more sign-in scopes, such as `openid email` |
| `nonce` | Recommended | A random value, 512 characters at most |
| `request_uri` | Only after a pushed authorization request (PAR) | The value that the PAR endpoint returned |

Two conditions go with the table. An ID token comes back only if `scope` includes `openid`. Also, `auth.claude.com` returns the `nonce` inside the ID token, and an app that sends one must check it there.